**In a Claude Code plugin hook, how do I refer to the user's working folder instead of the plugin's own files?**

Use `${CLAUDE_PROJECT_DIR}`. It is one of the path variables available to plugins, and it is usually the directory that the session started in. Keep the word "usually" in mind, since that is the normal value and not a promise for every case.

Claude Code substitutes the variable in hook commands and also exports it to hook processes. The other two path variables point at the plugin's own locations: `${CLAUDE_PLUGIN_ROOT}` is the install directory, and `${CLAUDE_PLUGIN_DATA}` is the directory that survives updates.